**Q: Sizing a vector index. What are the vector length and input limit for the Voyage 4 text models?**

Four of Voyage AI's latest-generation text embedding models share the same figures: `voyage-4-large`, `voyage-4`, `voyage-4-lite`, and `voyage-code-4`. Each has a context length of 32,000 tokens.

The embedding dimension is the count of numbers in each output vector. For these four models it defaults to 1024, and they also support 256, 512, and 2048. If you leave the default alone, plan your index around 1024-dimension vectors.

Neither the larger nor the lighter variant changes those numbers, so `voyage-4-lite` has the same context length and dimension choices as `voyage-4-large`. The open-weight `voyage-4-nano` is the exception to watch, because its default dimension is 2048.